**Which TestDino skill handles manual test execution runs?**

A tester may want an AI agent to list the manual runs for a release, create a new run, look inside one, hand a case to a colleague or record a case's outcome. Requests of that kind look like these:

```text
list manual runs for a release
create a manual run for sprint MS-12
mark TC-156 as passed in RUN-12
```

All of them concern manual execution runs and their case-level results in TestDino. The skill written for this work is `testdino-manual-runs`, which ships with the TestDino plugin in the anthropics/claude-plugins-community repository on GitHub.